**Explicit Unity state updates from Zoom Video SDK events**

Explicit updates to Unity state are the recommended outcome when the Zoom Video SDK reports an event to a Unity app. The SDK reports through callbacks, and the advice is to convert those callbacks into state updates. This recommendation is one of three design guidance points in the Video SDK Unity architecture reference of the Zoom Plugin, a partner-built Claude plugin in the anthropics/knowledge-work-plugins repository.